Kofi is a data engineer writing a nightly script that should pick up yesterday's recorded webinar-style sessions from his company's bucket. He needs to know the folder layout Zoom uses so the script looks in the right place.

His company records with the Zoom Video SDK and uses Bring Your Own Storage (BYOS), which saves cloud recordings directly to a customer's Amazon S3 bucket. The BYOS guide in the Zoom plugin for Claude gives the path where those recordings are stored:

```
Buckets/{bucketName}/cmr/byos/{YYYY}/{MM}/{DD}/{GUID}/cmr_byos/
```

Below the bucket name come the fixed folders `cmr/byos/`, then year, month and day folders, then a `{GUID}` folder, and finally `cmr_byos/`. Because the date is part of the path, Kofi's script can look under one day's folder and walk the GUID folders inside it.